Sessions in Claude Managed Agents, the individual runs a developer starts from an application, can work in parallel. A second session may begin while the first is still running. The result is two sessions in two containers, each working on a separate task at the same time, so the new task doesn't have to wait for the earlier one to end.